**Q: I added a remote MCP server in Claude and got bounced to a sign-in screen asking for access to a bunch of things. Do I just click through?**

Read the request before you approve it. Most remote MCP (Model Context Protocol) servers, meaning MCP servers hosted on the internet, require authentication. The method varies by server and commonly involves OAuth, API keys, or a username and password, and it may redirect you to a third-party provider or show a form inside Claude. During that step, review the permissions the server is requesting. Be cautious if approving would grant access to sensitive data or systems. Afterward, you can also open Claude's Connectors settings, click the connected server, and enable or disable its individual tools.